Priya administers Slack for a logistics company and keeps a spreadsheet of where one Claude Tag Bundle has been attached. The spreadsheet is always out of date, because colleagues forget to tell her about changes. She wants to read the current attachments directly.

The Claude API has a beta endpoint for this, List Bundle Targets. A Bundle Target is a Slack channel or Slack workspace that a Bundle is attached to, and the endpoint returns them for one Bundle:

```
GET /v1/organizations/claude_tag/bundles/{bundle_id}/targets
```

Priya replaces `{bundle_id}` with the Bundle's identifier and sends a GET request to `https://api.anthropic.com`. The reply covers both kinds of attachment, channels and workspaces, as long as her organization owns them. Attachments to anything else are not listed.